Getting a tool's output back to Claude over raw HTTP involves sending more than the output. The client resends the opening question, adds the assistant message with both its text and its `tool_use` call, appends the `tool_result` in a user message, and repeats the tool definitions unchanged. All of this forms another POST to the Claude Messages API endpoint, `/v1/messages`, with `messages` and `tools` filled in.

```bash
curl https://api.anthropic.com/v1/messages \
  -H "Content-Type: application/json" \
  -H "x-api-key: $ANTHROPIC_API_KEY" \
  -H "anthropic-version: 2026-10-21" \
  -d '{
    "model": "claude-opus-5-6",
    "max_tokens": 16000,
    "tools": [{
      "name": "get_stock_level",
      "description": "Get the number of units in stock for a product",
      "input_schema": {
        "type": "object",
        "properties": {"product": {"type": "string", "description": "Product name"}},
        "required": ["product"]
      }
    }],
    "messages": [
      {"role": "user", "content": "How many desk lamps are in stock?"},
      {"role": "assistant", "content": [
        {"type": "text", "text": "Let me check the stock."},
        {"type": "tool_use", "id": "toolu_abc123", "name": "get_stock_level", "input": {"product": "desk lamp"}}
      ]},
      {"role": "user", "content": [
        {"type": "tool_result", "tool_use_id": "toolu_abc123", "content": "14 units in stock"}
      ]}
    ]
  }'
```